`--strict` is a flag of `claude plugin validate`, the Claude Code command that checks plugin and marketplace manifests. It treats warnings as errors. Unrecognized fields and missing metadata are tolerated by the runtime, but under `--strict` they fail the validation run. A typical use is checking a plugin before you commit it:

```bash
claude plugin validate ./my-plugin --strict
```